**Q: I have a few Claude Code skills that I only ever trigger by hand. Can I stop their descriptions from taking up context? One of them was written by someone else.**

Yes, and the method depends on who wrote the skill. Claude Code normally shows Claude every skill's description at session start. For a skill that you invoke manually, set this on the skill:

```yaml
disable-model-invocation: true
```

With that set, the description stays out of the context window until you need the skill. For the skill you didn't author, use the `skillOverrides` setting instead. It achieves the same result from your Claude Code settings.